**Two strings, one slice, one struct**

Retrieval code usually ends up with three strings for each hit: a location, a heading and a body. When sending a hit to the Claude API from the Anthropic Go SDK, the first two go in unchanged, as `Source` and `Title`. The body goes into a `[]anthropic.TextBlockParam` slice for `Content`, and the citation setting is an `anthropic.CitationsConfigParam` struct for `Citations`. These fields belong to `anthropic.SearchResultBlockParam`, which represents a `search_result` block.

```go
block := anthropic.SearchResultBlockParam{
    Source:    location,
    Title:     heading,
    Content:   []anthropic.TextBlockParam{{Text: body}},
    Citations: anthropic.CitationsConfigParam{Enabled: anthropic.Bool(true)},
}
```